An hour into a migration, a data engineer named Kofi is tired of the flashing screen. He hesitates to change how Claude Code draws, since he chose a model, set tool rules at launch, and built up a long conversation.

He can run `/tui fullscreen` to switch to fullscreen rendering, a research preview. Claude Code relaunches and carries over:

- the conversation as it appears on screen
- the permission mode and effort level
- the model last picked with `/model`
- rules passed with `--allowed-tools` or `--disallowed-tools`
- the `--agent`, `--agents`, `--append-system-prompt`, and `--system-prompt-snapshot` flags
- a `--chrome` or `--no-chrome` launch flag, so Chrome integration stays on or off as he chose

If Kofi had launched with a restriction that can't be passed along, such as `--system-prompt`, Claude Code would decline to relaunch.